**Q: Beginner here, writing a small command-line tool in Java. Can I handle Claude's response piece by piece and then print a footer once it's all done, without async code?**

Yes, the synchronous client in the Anthropic Java SDK can do that. Streaming lets you process each chunk the moment it arrives rather than waiting for the full response. Open the stream in a try-with-resources statement and iterate over `streamResponse.stream()`. Here `client` is an `AnthropicClient` and `params` is your `MessageCreateParams`:

```java
try (StreamResponse<RawMessageStreamEvent> streamResponse = client.messages().createStreaming(params)) {
    streamResponse.stream().forEach(chunk -> {
        IO.println(chunk);
    });
    IO.println("No more chunks!");
}
```

Your footer belongs on the line after `forEach`, which runs when the chunks have run out. `IO.println` follows the JDK 25 style; on an earlier JDK, use `System.out.println`.